**Account requirement for Claude artifact invitations**

An email invitation to a Claude artifact (beta on Pro, Max, Ultra, Team and Enterprise plans) can be accepted only with a Claude account. The invitee can use an account they already have, even one registered under a different email address than the one you invited. Invitations limited to a parent organization are stricter and need an address at a company-verified domain. Claude doesn't tell you whether the person has an account.